Start fresh conversations for certain changes when you move to Claude Opus 5.6, because applying them midway through a conversation can mean dropping the blocks that fail. The affected changes are those that alter the `system` field (Ruby: `system_`; C#, Go: `System`) or the `tools` field (C#, Go: `Tools`) of a Messages API request. Identify the model you are leaving first, whether an earlier Opus model or Claude Sonnet 5 or later, because the steps toward `claude-opus-5-6` aren't the same for all of them.